The Anthropic Economic Index datasets stay freely available in full on Anthropic's website. This remains true alongside the connector in claude.ai, which lets people explore the index by asking Claude questions in plain language. The index measures how AI is actually being used in the economy, and the connector adds a way to reach that data without replacing the datasets.